**Q: My Python if/elif chain for Claude's browser actions falls off the end for names I haven't handled, like `get_page_text`, and I append nothing. Acceptable?**

It isn't. When the Claude API's browser use tool (`browser_toolset_20260801`) calls a member tool you never implemented or one you disabled, that block needs an error result, and an unanswered call gets the next request rejected. End the dispatcher, here `handle_browser_action(name, tool_input)`, with a raise:

```python
raise ValueError(f"Unknown or unimplemented member: {name}")
```

The loop over the turn's blocks catches it and fills in that block's `tool_result` dictionary:

```python
try:
    result["content"] = handle_browser_action(block.name, block.input)
except Exception as err:
    result["content"] = f"Error: {err}"
    result["is_error"] = True
    failed = True
```

The `failed` flag makes the loop skip later calls in the turn while still answering them.